After an agent finishes its work, does the transcript of the session go away by itself? In Claude Managed Agents (beta) it does not: sessions are stateful resources, and a transcript remains until the developer deletes it. As for eligibility, self-hosted Managed Agents under Legacy ZDR is the sole exception to the general rule, which is that Managed Agents is not eligible for ZDR (zero data retention).